During a practice run, a trainer who coaches junior advisors expects the demo to keep going, since the assistant tends to suggest related subjects. It is meant to stop after one exchange, and he wants to explain why to his class.

In Anthropic's Claude for Financial Advisors plugin, the CAIS onboarding example consists of a single question to CAISey, CAIS's assistant: "What is an interval fund, and how do its repurchase windows work?" The rules tell Claude to ask it once and nothing after it, so the follow-up topics CAISey offers are left unasked. The question also names no household, and for that reason it carries no identity request, a subject covered under "The questions" in the plugin's `ask-caisey.md`.